**A colleague says a complete value in `subject_prefix` always acts as an exact match, for Entra or any other provider. Is that how Anthropic federation rules work?**

That holds for Entra, but not as a general rule. A Workload Identity Federation rule can test the token's subject with `subject_prefix`, alongside the `claims` map or in place of it. For Azure managed identities, Microsoft Entra ID's `sub` values are canonical GUIDs of fixed length. A prefix containing the whole 36-character object ID therefore matches that one subject and no other.

The guarantee comes from how Entra formats its subjects. It isn't a property of `subject_prefix` itself, so don't assume it for other identity providers. Even with Entra, a wildcard or partial GUID matches more identities than you intend.